A data-analysis notebook lets users flip settings mid-chat: "think harder", "faster replies", "return results in a different JSON shape". The developer maps each toggle to a Claude API request setting and sees input costs jump after a toggle is used.

Those toggles invalidate the Claude prompt cache, which reuses a request prefix at a reduced price. Invalidating changes include altering any of these:

- `effort`
- the thinking configuration
- the `speed` setting
- the system prompt
- a tool definition

Switching the output format used with structured outputs also invalidates the cache for that conversation.

After such a change, the affected part of the prefix is written again instead of read. The notebook can hold these settings steady within a conversation, schedule changes for a natural break, or use a cache-preserving form where the model supports one, such as per-message effort (in beta).